A lock in Claude for Government Config prevents the levels below from changing a setting. To apply one on the tenant Config page or at either group level (tenant-wide group settings or organization group settings), expand the setting, choose **Must use this value**, and save. Lower levels then see the setting marked **Locked by** the level that locked it and cannot change it. Settings that only a tenant administrator can set don't need a lock. At the organization group level, only three lists are lockable: **Allowed connectors**, **Approved plugin sources**, and **Blocked plugin sources**.